To stop an agent from fetching URL content without giving up its other built-in tools, a Python developer includes the whole toolset and disables just that tool. Only the exception has to be listed, since the toolset in the Claude Managed Agents beta starts fully enabled. The entry `{"name": "web_fetch", "enabled": False}` goes in `configs`, and the method that creates the agent, here on `claude-opus-5-6`, is `client.beta.agents.create`:

```python
agent = client.beta.agents.create(
    name="Coding Assistant",
    model="claude-opus-5-6",
    tools=[{
        "type": "agent_toolset_20260401",
        "configs": [{"name": "web_fetch", "enabled": False}],
    }],
)
```